**Q: Regulatory affairs person here. What does Amass have on approvals, and is there underlying document text or only summary records?**

Both are there. RegulatoryCore, the regulatory dataset in the Amass Connector, holds 7K+ FDA and EMA approvals according to the connector's Claude marketplace listing. Those approvals are backed by 466K+ parsed document sections. The sections come from labels, SmPCs (summaries of product characteristics), EPARs (European public assessment reports), review documents and regulatory history. The two numbers count different things: 7K+ refers to approvals, while 466K+ refers to document sections. The connector has a tool named `get_amass_regulatorycore_document_section` in addition to its RegulatoryCore search and record tools.